A portfolio strategist had found one betting market that closely matched a risk he was tracking. He suspected that other markets, perhaps worded differently, were asking essentially the same thing, and he did not want to guess at search terms until he stumbled on them.

Lukka Prediction Markets Data MCP, a connector in the Claude marketplace, handles this with embedding-based similarity. That method surfaces related markets that rest on the same underlying question. Starting from the market he already knew, the strategist could ask Claude for related ones and review what the Lukka connector returns. Its tool list includes one named `prediction-markets___GetSimilarMarkets`. Because the connector also normalizes several venues, including Kalshi and Polymarket, behind one interface, he could then compare a question listed on two platforms side by side.